**I write apps against the Claude API through Claude Platform. Are Inference hooks or the Compliance API something I should be adopting?**

Both features are aimed at a different audience: the security, legal, and compliance teams of Claude Enterprise organizations. Inference hooks let those teams allow or deny governed requests before inference, through an AI security server that Anthropic calls. The Compliance API lets them retrieve records afterward for audit and export.

For Inference hooks the boundary is explicit. They're available only to Claude Enterprise organizations, Claude Platform organizations (API access through the Platform) are out of scope, and Amazon Bedrock and Google Cloud don't offer them. A developer's part in Inference hooks is building the AI security server that evaluates each request for an Enterprise organization.